# Comparing identifier formats in the Claude Tag Slack channel resource

The `anthropic_beta_claude_tag_slack_channel` resource in the Anthropic Terraform provider describes a Slack channel set up for Claude Tag. Inside its read-only `sources` attribute, several strings identify channels and workspaces. Their names look alike, but their prefixes tell them apart.

| Block | String | What it identifies | Starts with |
|---|---|---|---|
| `slack_channel` | `slack_channel_id` | The channel | `slch_` |
| `slack_parent_channel` | `slack_channel_id` | The parent channel | `slch_` |
| `slack_workspace` | `slack_workspace_id` | The workspace | `slws_` |
| `slack_grid_channel.slack` | `channel_id` | The channel, by Slack's identifier | `C` or `G` |
| `slack_grid_channel.slack` | `workspace_id` | The workspace the channel is in, by Slack's identifier | `T` |

All five strings are read-only, and all five appear under both `sources.instructions` and `sources.model`. The `slack_parent_channel` and `slack_workspace` blocks carry the same strings under `sources.guest_policy` as well.

Two of the rows share both a name and a prefix. A `slack_channel_id` in `slack_channel` and a `slack_channel_id` in `slack_parent_channel` each begin with `slch_`, so the enclosing block is what says whether the value refers to the channel or to the parent channel.

The workspace rows differ in both name and prefix. In `slack_workspace`, the string is `slack_workspace_id` and opens with `slws_`. In `slack_grid_channel.slack`, the string is `workspace_id`, holds Slack's identifier, and opens with `T`; the documentation illustrates it with `T0123ABCD`. Its neighbor `channel_id` opens with `C` or `G`, and the documented example is `C0456EFGH`.